**Q: Our legal ops people and in-house lawyers each prep for firm reviews differently. Can Claude Cowork help us standardize?**

It can, if you build the review into a custom skill and share it. A skill such as `/counsel-spend-review`, made from an outside counsel review you have already refined with Claude, carries your billing guidelines, your variance thresholds and your talking-point format. When you share that skill with teammates, legal ops and the in-house owners run every firm the same way, and each relationship-partner conversation starts from the same prep.